**Q: New matter, not logged yet, and I'm in a hurry. Can I have `/legal-hold` issue the hold now and do intake afterward?**

No. The legal-hold skill in the litigation-legal plugin of anthropics/claude-for-legal has a conflicts gate that it labels unbypassable. It tells Claude to check `_log.yaml`, the matter log, for the matter slug first. If the slug is missing, Claude is to refuse to issue, refresh or release a hold and to send you to:

```
/litigation-legal:matter-intake
```

The skill's reason is that intake runs the conflicts check and writes the log row. Without that row there is nothing to track `last_refresh`, `next_refresh` and `released` against.